Commuters get delay notices from a city transit service whose backend is written in Go. The raw notices are full of dispatcher shorthand, and a developer wants Claude to rewrite them in plain language.

The Anthropic Go SDK calls the Claude API from Go, and its module path ends in `/v2`:

```bash
go get github.com/anthropics/anthropic-sdk-go/v2
```

```go
package main

import (
	"context"
	"fmt"
	"log"

	"github.com/anthropics/anthropic-sdk-go/v2"
)

func main() {
	client := anthropic.NewClient()
	params := anthropic.MessageNewParams{
		Model:     anthropic.ModelClaudeOpus5_6,
		MaxTokens: 1024,
		Messages: []anthropic.MessageParam{
			anthropic.NewUserMessage(anthropic.NewTextBlock("Rewrite for riders: NB 14 held at depot, 12 min")),
		},
	}
	message, err := client.Messages.New(context.TODO(), params)
	if err != nil {
		log.Fatal(err)
	}
	fmt.Println(message.Content)
}
```

The text is wrapped in `anthropic.NewTextBlock`, which goes inside `anthropic.NewUserMessage`. `anthropic.ModelClaudeOpus5_6` selects Claude Opus 5.6. `client.Messages.New` takes a context and the parameters and returns a message and an error; the reply is in `message.Content`.